`@anthropic-ai/aws-sdk` is the TypeScript package for Claude Platform on AWS, whose platform-specific SDK client is in beta. Its counterparts are `Anthropic.Aws` for C#, `github.com/anthropics/anthropic-sdk-go/v2/aws` for Go, `com.anthropic:anthropic-java-aws` for Java, `anthropic-ai/sdk` for PHP, `anthropic` for Ruby and `anthropic --features aws` for Rust. The PHP and Ruby names match the ones used for Amazon Bedrock.